**Q: I heard the plugin-dev command-development skill already covers how commands work with agents, skills and hooks. True, or is that still planned?**

True. The README of Anthropic's command-development skill, which teaches how to write Claude Code slash commands, marks integration patterns (coordinating agents, skills and hooks) as completed. It is one of three enhancements listed as done:

- **Plugin command patterns**: the `${CLAUDE_PLUGIN_ROOT}` environment variable, discovery and organization
- **Integration patterns**: coordination of agents, skills and hooks
- **Validation patterns**: input, file and resource validation, plus error handling

The same README keeps a separate list of four enhancements that it describes as remaining and in progress.